The Antitrust Policy for the Model Context Protocol (MCP) project lists costs and market shares among the topics prohibited in Project Meetings, which are project-related or sponsored meetings, conference calls and other forums. Participants must not, in fact or appearance, discuss or exchange information on an individual company's current or projected cost of procuring, developing or manufacturing any product. An individual company's market share, for any one product or for all products, is likewise excluded.